The Usage and Cost Analytics API can break down Claude usage and cost by tag, such as a cost code. Since December 16, 2026, the breakdown covers projects and also the chats and sessions that sit outside projects. This capability is in beta, and it is limited to eligible Claude Enterprise organizations.